# Process of elimination: Claude models for the `jp` prefix on Amazon Bedrock

Suppose an application on Amazon Bedrock's `bedrock-runtime` endpoint has standardized on the `jp` prefix. A prefix is the first part of an inference profile ID, and it sets where AWS sends a request through cross-region inference (CRIS). Since models differ in the prefixes they take, candidates drop out family by family. Deprecated and limited-availability models are left aside here.

**Fable drops out entirely.** Claude Fable 5.2 (`anthropic.claude-fable-5-2`) takes `global`, `us` and `eu`. Claude Fable 5.1 (`anthropic.claude-fable-5-1`) and Claude Fable 5 (`anthropic.claude-fable-5`) stop at `global` and `us`. None is listed for `jp` or `au`.

**The 5.6 models drop out.** Claude Opus 5.6 (`anthropic.claude-opus-5-6`) and Claude Sonnet 5.6 (`anthropic.claude-sonnet-5-6`) are limited to `global` and `us`.

**Three models miss by one prefix.** Claude Opus 5 (`anthropic.claude-opus-5`), Claude Opus 4.6 (`anthropic.claude-opus-4-6-v1`) and Claude Sonnet 5 (`anthropic.claude-sonnet-5`) take `global`, `us`, `eu` and `au`, and lack `jp`.

**Seven remain.** Each takes all five prefixes (`global`, `us`, `eu`, `jp`, `au`), so each has a `jp` ID:

| Model | Inference profile ID |
| :-- | :-- |
| Claude Opus 5.5 | `jp.anthropic.claude-opus-5-5` |
| Claude Opus 4.8 | `jp.anthropic.claude-opus-4-8` |
| Claude Opus 4.7 | `jp.anthropic.claude-opus-4-7` |
| Claude Sonnet 5.5 | `jp.anthropic.claude-sonnet-5-5` |
| Claude Sonnet 4.6 | `jp.anthropic.claude-sonnet-4-6` |
| Claude Haiku 5.5 | `jp.anthropic.claude-haiku-5-5` |
| Claude Haiku 4.5 | `jp.anthropic.claude-haiku-4-5-20251001-v1:0` |

The result reflects Anthropic's model table. AWS adds prefixes as a model ages, so a model eliminated above may show `jp` on its entry in AWS's Anthropic model cards.